Luis, a program coordinator at a construction company, has paused the Claude rollout. Department heads are still arguing about what to call their teams, and nobody in finance has agreed to own the invoices.

Neither issue blocks group setup in Claude Enterprise. Of the six prerequisites to check before choosing a group structure, these are the two that are not must-dos.

A naming convention for Claude groups can run in parallel with setup. It is easy to agree on before groups exist, and renaming later just needs a resync. The billing owner is needed for the contract and for the spend decisions, and identifying that person can wait until the spend decisions.

Luis can resume work on the four must-dos: two Owners as lockout insurance, the identity provider connection with enforced single sign-on, the provisioning app, and a verified, claimed domain.